**Attributes of the `<claude-code-hint />` tag**

The `<claude-code-hint />` tag, which a CLI emits to recommend an official-marketplace plugin in Claude Code, takes three attributes, all required. `v` is the protocol version, and `1` is its only supported value. `type` is the hint kind, and `plugin` is its only supported value. `value` is the plugin identifier in `name@marketplace` form. Values may be double-quoted or unquoted, but an unquoted value can't contain whitespace.

```text
<claude-code-hint v="1" type="plugin" value="example-cli@claude-plugins-official" />
```